**Our issue tracker has `acme-prod` and `acme-sandbox` accounts behind a single MCP URL. Can I put both workload authorization grant credentials in one vault and let the agent choose?**

Keep them apart. In Claude Managed Agents, a session uses one credential per server URL. With workload authorization grants (beta), create one `wag` credential per account, each in its own vault, with `aud_tenant` set to that account's identifier.

The `auth` object for the production credential:

```json
{
  "type": "wag",
  "mcp_server_url": "https://mcp.example.com/mcp",
  "aud_tenant": "acme-prod"
}
```

The sandbox credential uses `"aud_tenant": "acme-sandbox"` and lives in a second vault. When you create a session, reference only the vault for the account that session should work in.